A small team behind a library-catalog tool keeps its worker's access token in a `.env` file that was once committed to the repository. Their incident plan reads, in full, "ask Anthropic to shut it off right away."

That plan relies on something Anthropic cannot do. The token is the `ANTHROPIC_ENVIRONMENT_KEY` (`sk-ant-oat01-...`) of a Claude Managed Agents self-hosted environment, where tools run on the team's own infrastructure. Anthropic cannot fast-revoke a leaked environment key, and custody and rotation both fall to the customer.

The team should move the key out of the file and into a secrets manager, and have the worker receive it from there. Because the commit exposed the value, the key should be rotated now. Keys are generated in the Console, on the environment's page, with "Generate environment key". Each one grants access to one environment's work queue.